A homebrew recipe assistant converts each block of a Claude response to a dictionary with `model_dump()`. Ordinary chats work, yet the API refuses the history once it contains a conversation summary.

The summary is a `compaction` block from on-demand compaction, a Claude API beta using the `compact-2026-09-04` header. In Python, a plain `model_dump()` adds `citations: null` and `text: null` to that block, and the API rejects it with those extras.

One remedy is to call `client.beta.messages` and put the response's `content` straight into the history. If the assistant stays on `client.messages` and serializes blocks by hand, either of these avoids the nulls, where `summary` is the compaction response:

```python
blocks = [block.to_dict() for block in summary.content]
# or
blocks = [block.model_dump(exclude_none=True) for block in summary.content]

history = [{"role": "assistant", "content": blocks}]
```

Later requests that carry the block still need the beta header.